**Q: Everything in a Code session goes through our launcher, so the Terminal pane and the Browser pane's dev server are sandboxed too, right?**

They aren't. Claude Desktop on 3P runs some of Claude's tools itself, outside the corporate launcher and outside the sandbox that the launcher applies on macOS. The development server for the Browser pane and the Terminal pane's tools are in that group.

An administrator turns them off by adding two names to the `disabledBuiltinTools` setting:

- `mcp__Claude_Browser__preview_start` for the Browser pane's development server
- `mcp__terminal` for the Terminal pane's tools

Other tools also run outside the sandbox, such as the pull request tools and users' local MCP servers, and each needs its own entry or setting.